**Am I right that `recording.completed` is the Zoom webhook event for knowing a cloud recording is available? And is there one for new users?**

You are right. The Zoom webhook event `recording.completed` signals that a cloud recording is ready. For new users, the event is `user.created`, which signals that a new user was added.

Both appear among the common events listed by the `setup-zoom-webhooks` skill, part of the partner-built Zoom plugin in Anthropic's anthropics/knowledge-work-plugins repository. An app that processes recordings would subscribe to `recording.completed`, while one that tracks account additions would subscribe to `user.created`. The recording case also has its own trigger phrase in the skill, "recording completed webhook".